The founder of a two-person scheduling app has to leave his desk for an afternoon of customer visits. He has just set Claude on a piece of engineering work, and he has two worries: that everything will stop when he walks out, and that he will have no way to change course if he thinks of something on the train.

Anthropic addressed both points when it announced the beta of Claude Code's redesigned projects on September 17, 2026, for select Pro and Max Claude Code users. In a redesigned project, the work keeps going after the user steps away. The user can also steer the project from a phone. So the founder, if he is in the beta, can leave for his visits and redirect the work from his phone between meetings.